A senior counsel signing off on a contract memo wants to see at a glance whether it agrees with the risk assessment done earlier for the same vendor. The dpa-review skill in the privacy-legal plugin (anthropics/claude-for-legal) tells Claude to cite any prior output it finds, such as a `use-case-triage` result, inside its Data Processing Agreement review. The skill offers two forms:

```
"Prior triage ([date]) rated this [risk level] and conditioned approval on [X]. This DPA review is consistent with that finding."

"Prior triage ([date]) rated this [risk level]. This DPA review departs from that finding because [reason — new facts, different scope, contract term that changed the picture]."
```

Either way, the memo names the date and risk level, and any departure comes with its reason.